A photo-backup product has a Java class called `S3Upload` that Claude can call, and its dashboards already label the action `upload_photo`. The developer is about to rename the class just to make the two line up. Renaming isn't needed. By default, the Anthropic Java SDK names a tool, a function Claude can request, after the class's simple name in snake case, which here yields `s3upload`. Annotating the class with `@JsonTypeName` overrides that, and the SDK takes the annotation's value exactly as written, with no case conversion.

```java
@JsonTypeName("upload_photo")
@JsonClassDescription("Upload a photo to backup storage")
static class S3Upload {

    @JsonPropertyDescription("The path of the photo")
    public String path;
}
```

Register it with `.addTool(S3Upload.class)` on the beta `MessageCreateParams` builder. Any dispatch code that checks `toolUseBlock.name()` should then compare against `"upload_photo"`.